On her first day with a Zoom App codebase, a freelance JavaScript developer is asked to let the app's settings screen talk to its in-meeting panel. She needs the opening lines of code: which package to import and what to declare up front.

The Zoom plugin in Anthropic's knowledge-work-plugins repository gives this setup in its zoom-apps-sdk skill's app communication example. The SDK is imported from `@zoom/appssdk`, and `zoomSdk.config()` is called with four capabilities and version `'0.16'`:

```javascript
import zoomSdk from '@zoom/appssdk';

await zoomSdk.config({
  capabilities: ['connect', 'postMessage', 'onConnect', 'onMessage'],
  version: '0.16'
});
```

The list matches what the rest of the example uses. `connect` and `postMessage` are the two methods that link the main client instance with the meeting instance and send data, while `onConnect` and `onMessage` are the two events that an instance listens for.